`files/_data.jsonl` is the content file in a Compliance API ZIP download of a Claude Data dashboard (`claude_dashboards`) or a Claude Motion film (`claude_motion`), with one JSON object per line. It omits uploaded files. A record in it can still hold the address of an uploaded file, or a small image, font or sound. The archive comes from the Download Code Artifact Content endpoint, `GET /v1/compliance/apps/code/artifacts/{artifact_id}/content`, with `multi_file_format=zip`.